**Q: Can users skip approvals in Claude tab tasks on Claude Desktop 3P?**

Yes, under two conditions. The app must be Claude Desktop 20.3155.0 or later, and an administrator must set `skipApprovalsEnabled` to `true`. With both in place, a task in the Claude tab of Claude Desktop on third-party (3P), the mode that routes inference through your organization's configured provider, offers the **Skip all approvals** mode. If a user can't find the option, check the installed version number first, then confirm that the administrator setting is on.